**Odd one: I didn't try to install anything today, yet when I opened `/plugin` in Claude Code and clicked over to Errors, it says `Marketplace "claude-plugins-official" not found`. Where is that coming from?**

It comes from your settings. The **Errors** tab of the `/plugin` panel is Claude Code's list of load failures, and this message appears there when a plugin listed in your settings names a marketplace (a plugin catalog) that you haven't added. No install command is needed to trigger it. For the official marketplace, add it in a session:

```text
/plugin marketplace add anthropics/claude-plugins-official
```

Afterward, `/plugin marketplace list` shows it among your marketplaces.